**Before I add Bota to Claude: could Claude end up deleting an old recording or sending one to somebody? And is it going through my recordings in the background?**

Neither happens with the Bota plugin. The plugin, which connects Claude to the meetings, calls and conversations recorded on your Bota device, is read-only. Claude can do three things with those recordings: search them, read them and play them. It can't change, share or delete them. On the second point, the Claude marketplace listing for Bota states, "Claude reads recordings only when you ask about them." A request to tidy up your library by removing old recordings, or to pass one along to a colleague, falls outside what the plugin lets Claude do.